A furniture maker buys all of its packaging from one supplier, and the owner has started asking what could go wrong with that arrangement beyond a price increase.

Risk assessment is one part of the evaluation framework in `/vendor-review`, a skill in the Operations plugin from Anthropic's anthropics/knowledge-work-plugins repository. It covers five areas:

- the vendor's financial stability
- its security and compliance posture
- concentration risk, which means dependency on a single vendor
- contract lock-in and exit terms
- business continuity and disaster recovery

The owner's worry about having one source of packaging falls under concentration risk, while the question of how hard it would be to leave falls under lock-in and exit terms. She runs `/vendor-review` with the supplier's name and supplies the contract terms, and the framework sets all five areas as ground for the review to examine.